Pre-warming is a Claude prompt caching technique that removes cache-miss latency from the first real request. The application sends a request with `max_tokens: 0` at startup, or on an interval. The Claude API runs prefill, meaning it processes the input prompt, and writes the cache at the `cache_control` breakpoint. In the Python SDK, with `SYSTEM_PROMPT` holding the shared prompt:

```python
client.messages.create(
    model="claude-opus-5-6",
    max_tokens=0,
    system=[{"type": "text", "text": SYSTEM_PROMPT,
             "cache_control": {"type": "ephemeral"}}],
    messages=[{"role": "user", "content": "warmup"}],
)
```